# Decision guide: can your connector offer signing in with Claude?

Signing in with Claude lets people sign up for your product with their Claude account while they add your MCP connector. Work through these questions before writing code.

**Is the listing eligible?** You need a published listing that is Verified, and Anthropic decides which listings are Verified. The connector has to be remote, with one server address, and its **Authentication requirement** must be **Always required**. A connector that shows a form in Claude before connecting, such as a region picker, doesn't qualify.

**Do you have a Claude Platform account?** That means a Claude Console organization on the Claude API in which you hold the Admin role. If your only access to Claude is through a cloud platform, create a separate organization.

**Can one Claude account manage both sides?** The option is configured through an OAuth app in the Console, and the connector shows up in that app's settings only for a Console organization Admin who also manages the listing on claude.ai. Choose an Owner or Primary Owner if you are on a Team or Enterprise plan.

**Can you change your authorization server?** You must be able to modify its authorization endpoint, its login page and its permission screen. Vendor hosting is acceptable provided you can still make those changes. Building and publishing also call for items such as a test server and your own domain.

**Can you accept prerelease software?** Signing in with Claude is a Beta Service, provided under your agreement with Anthropic (the Commercial Terms of Service, for example) and the Service Specific Terms. Endpoints, parameters and behavior can change while the beta lasts, and the service might not be suitable for production use.